**My Code Review got interrupted halfway through. Should I kick off another one?**

Check the summary first. Code Review, the Claude Code feature that reviews GitHub pull requests, reports its progress through a check run named **Claude Code Review**. If that check run's summary reads "The review session was interrupted before it could finish. A new review of this commit has been queued automatically.", a replacement review of the same commit is already lined up, so wait for it instead of triggering one yourself.

Manual retriggering is for the other case: the check run is titled **Code review failed** or **Code review timed out**, and its summary doesn't carry that message about an automatically queued review.